A pub-quiz hosting service on the first-party Claude API keeps two files naming the models that accept a processing location, one for single calls and one for agent sessions. The files keep drifting apart.

They can be merged. For data residency, which uses `inference_geo` to set where inference runs, the Claude API lists the same 18 models for the Messages API and for Claude Managed Agents: Claude Fable 5.2, 5.1 and 5; Mythos 5.2, 5.1, 5 and Mythos Preview; Opus 5.6, 5.5, 5, 4.8, 4.7 and 4.6; Sonnet 5.6, 5.5, 5 and 4.6; and Haiku 5.5.

The merged file should be labeled as specific to the Claude API. Claude Mythos Preview is on no other platform's list: both Claude Platform on AWS and Claude Models on Google Cloud (Anthropic managed) omit it.